`/pre-meeting`, a skill in Anthropic's Claude for Financial Advisors plugin, has Claude ask which saved portfolio to run analytics on only when there is a real choice. If several are plausible, or one predates the review period, Claude shows each by name and date and asks once whether to analyze one, save a new one from today's holdings, or leave the analytics out. The save option states that Claude can't delete it afterwards and that picking it is the OK to save. With exactly one current match, Claude says which it is using and asks nothing. With nothing saved, it builds one once the advisor agrees.